**Briefing: Microsoft Dataverse Plugin**

**What it is.** The Claude plugin marketplace on claude.com carries a plugin named Microsoft Dataverse, made for coding agents.

**What it connects to.** AI coding agents use it to reach Microsoft Dataverse. In the words of the listing, Dataverse is "the enterprise-grade data platform behind Dynamics 365 and Power Platform."

**Who it is for.** The listing names two audiences, developers and business users. Its stated aim is that both groups find Dataverse accessible, secure, and easy to operate.

**What it covers.** The plugin handles record CRUD (create, read, update, delete), bulk data operations, and advanced queries. It also covers schema and metadata, administration, security, environment management, and solution lifecycle. This work runs through MCP (Model Context Protocol), CLI (command-line interface), and SDK (software development kit) workflows.

**How the work is coordinated.** Specialized agent skills come with the plugin. According to the listing, they orchestrate seven parts of the Dataverse workflow:

- schema authoring
- record creation and updates
- bulk data import
- advanced queries and analytics
- solution lifecycle management
- environment administration
- security and access controls

**What requests look like.** Several example prompts in the listing go beyond reading and writing records. A schema request reads "Create a customer feedback table with name, rating, and comment columns". A solution request reads "Pull the schema and pack it into a solution". An administration request reads "Add a teammate to the sales team on the dev environment".